A farmers market stall manager looks fine on the developer's large monitor, where every connector test has run so far. The terms checkbox, the side-by-side sign-up fields and the allow button have never been viewed any narrower.

That leaves a gap for a product that lets new users sign up with Claude while adding its connector in Claude, a beta capability whose behavior can change. The pages that the product serves in this flow might open in a small browser window or in a phone's browser, so developers check that they work at that size. For the stall manager, the check covers the login page with its Claude button, the optional Continue with Claude page, the privacy policy and terms, any sign-up steps, and the permission screen where a vendor allows Claude to access their account.